**Where a Claude turn can be resumed with a token**

A developer who calls Claude through Converse on Amazon Bedrock's bedrock-runtime can't resume turns that way, because InvokeModel is the only supported route there. AWS GovCloud is excluded from both Amazon Bedrock and bedrock-runtime availability. Beyond Bedrock, the capability is offered on Microsoft Foundry, on both the Google managed and Anthropic managed versions of Claude Models on Google Cloud, on Claude Platform on AWS, and on the Claude API. The feature is called Resumable Messages, and it is a beta in each of these places.